After an authentication error in Claude Code GitHub Actions with a cloud provider, place the workflow file beside the repository's list of secrets and compare them. An Amazon Bedrock workflow references `AWS_ROLE_TO_ASSUME`. Google Cloud's Agent Platform uses `GCP_WORKLOAD_IDENTITY_PROVIDER` and `GCP_SERVICE_ACCOUNT`. Microsoft Foundry relies on `AZURE_CLIENT_ID`, `AZURE_TENANT_ID`, and `AZURE_SUBSCRIPTION_ID`. What must agree is the secret names: each reference like the one below should correspond to a secret you added under that name.

```yaml
client-id: ${{ secrets.AZURE_CLIENT_ID }}
```